**Q: The message holding my late tool result contains nothing else, yet the Claude Messages API still answers `` `tool_result` blocks must come before other content ``. My harness does append a standalone user message with a progress reminder each turn. What should change?**

A: The reminder is the cause. It sits in its own `user` message right before the late result, meaning the `tool_result` block that follows an async call's earlier running result. Because the API merges consecutive `user` messages, the reminder's text lands ahead of that block and the request gets a 400 `invalid_request_error`.

Two fixes work. Have the harness add the reminder after the results, so that the `tool_result` blocks come first. Alternatively, drop the reminder from that position if Claude doesn't need it. Reordering blocks inside the result's own message can't help, since that message has nothing else to reorder.